A shared logging helper might serve two clients, one built on the native Claude API and one built on an official OpenAI SDK pointed at `https://api.anthropic.com/v1/`. The helper cannot look up the request ID under a single name. Calls from the OpenAI SDK pass through Anthropic's compatibility layer, which puts the Claude API request ID somewhere other than the `request-id` header. For that client, the helper should read `x-request-id`, a header the layer fully supports.